**`ToolError`, `ToolsetUsageError` and everything else**

`ToolError` and `ToolsetUsageError` are two of three error cases in the browser toolset, a beta feature of Anthropic's Python and TypeScript SDKs for Claude's browser use tool. They apply to errors raised by the SDK or by a member (a browser action in your driver).

| Exception | What Claude receives | Run |
| --- | --- | --- |
| `ToolError` | An error result holding its message | Goes on |
| `ToolsetUsageError` | Nothing | Ends |
| Any other | An error result: `ClassName: message` (TypeScript: `Error: message`) | Goes on |